# Two layers of failure in Claude Enterprise marketplace validation

Before connecting a Git marketplace, a Claude Enterprise organization can check it with two Plugins API endpoints: `POST /v1/organizations/plugin_marketplaces/validate_repository` for a public GitHub repository, and `POST /v1/organizations/plugin_marketplaces/validate_archive` for an uploaded `.zip`. Failures arrive either as an HTTP error or inside a successful report.

**The HTTP layer judges the request.** `validate_repository` answers `400` when its body is not a JSON object or holds a field other than `repository_url` and `ref`. It does the same when `repository_url` is absent, exceeds 2,048 characters, embeds credentials, or departs from `https://github.com/{owner}/{repo}`. A trailing `.git` passes; a different host, an extra path such as `/tree/main`, or a port other than 443 or 80 fails. `validate_archive` answers `400` unless the body is `multipart/form-data` with one `archive` part, sent as a file part with a file name, and no other form field. It answers `413` when that part or the declared body length tops 32 MB, which is solved by trimming the archive or validating by URL.

**The report layer judges the content.** Every finding carries a stable code. `manifest_error_code` is set when nothing could be validated, while each `plugin_errors` entry and each warning has its own `error_code`. For a plugin with several problems, `error_code` belongs to the first one and `error` combines all the messages.

Some report codes describe temporary trouble, so resending the identical request might work later: `marketplace_host_rate_limited`, `marketplace_host_server_error`, `marketplace_host_timeout`, `marketplace_host_unreachable`, `marketplace_repo_access_denied`, `marketplace_sync_transient_fetch_budget_exhausted`, `marketplace_validate_network_error`, and usually `marketplace_validate_deadline_exceeded`.